A game studio's developer is giving Claude a path to an in-cluster bug-tracker MCP server. She runs `helm install`, and the terminal sits waiting for a while. When the prompt returns, she looks for the Job that did the setup work and finds nothing.

Both observations are normal for the Anthropic Helm chart for MCP tunnels, a research preview on Claude Platform, when it uses programmatic access. In that mode a setup component authenticates through Workload Identity Federation, fetches the tunnel token, generates a CA and server certificate, and registers the CA with Anthropic.

That component runs as a Helm pre-install hook Job, which is why `helm install` blocks until the work completes. Helm removes the Job automatically once it succeeds, so its absence is expected after a good install. If `helm install` instead fails with a hook error, she should look into setup component authentication failures.